Mei runs a two-person agency that builds booking sites. Her coding assistant has just generated a file of project notes, and she wants to know what to do with it before her partner starts relying on it.

The file is a CLAUDE.md, produced by Claude Code's `/init` command to give Claude context about the project. Anthropic's November 2025 guide suggests four next steps after running `/init`:

1. Review the generated content for accuracy.
2. Add workflow instructions Claude couldn't infer, such as branch naming conventions, deployment processes and code review requirements.
3. Remove generic guidance that doesn't apply to the project.
4. Commit the file to version control so the team benefits.

Mei checks the listed commands, writes down how the two of them name branches and deploy, deletes advice irrelevant to a booking site, and commits the result so her partner gets it too.